**Timeline: a video frame on its way to a WinForms picture box**

This sequence follows one frame through the C++/CLI wrapper patterns in the Zoom plugin's Video SDK Windows guide, found among the partner-built plugins of Anthropic's knowledge-work-plugins repository.

**Stage 1, background thread.** The native callback fires, and the handler converts the frame before raising an event:

```cpp
void NativeEventHandler::onVideoFrame(YUVData* frame) {
    ManagedWrapper^ wrapper = m_managed;
    if (wrapper) {
        Bitmap^ bitmap = wrapper->ConvertYUVToBitmap(frame);
        wrapper->FireVideoFrameEvent(bitmap);
    }
}
```

**Stage 2, locking.** The conversion creates a `Format24bppRgb` Bitmap and calls `LockBits` with `ImageLockMode::WriteOnly` for direct memory access through `Scan0`. The guide puts this at 100x faster than `SetPixel`.

**Stage 3, reading YUV420.** For each pixel, Y comes from index `y * width + x`. U and V share the index `(y / 2) * (width / 2) + (x / 2)`, added to `width * height` for U and to `width * height + (width/2)*(height/2)` for V.

**Stage 4, BT.601 conversion.** Subtracting 16 from Y gives C, and subtracting 128 from U and from V gives D and E. Red is (298C + 409E + 128) >> 8, green is (298C − 100D − 208E + 128) >> 8, and blue is (298C + 516D + 128) >> 8.

**Stage 5, unlocking and firing.** `UnlockBits` runs before the bitmap is returned. The event is then fired, still on the native thread, and the wrapper leaves marshaling to the consumer.

**Stage 6, C# handler.** The WinForms subscriber to `VideoFrameReceived` tests `InvokeRequired`. A true result leads to `BeginInvoke(new Action(() => pictureBox.Image = e.Frame))`, and a false result leads to the direct assignment `pictureBox.Image = e.Frame`.